Ana does data engineering for an agricultural cooperative and signs in to everything through `gcloud`. She wants to register a Claude agent under her Google Cloud project and can't work out where the project and workspace belong.

On Google Cloud (Anthropic managed), both go in the URL path of the Create Agent call, which is part of the Managed Agents beta. Authentication uses a bearer token printed by `gcloud`:

```bash
curl https://claude.googleapis.com/v1/projects/$ANTHROPIC_GOOGLE_CLOUD_PROJECT/locations/global/workspaces/$ANTHROPIC_GOOGLE_CLOUD_WORKSPACE_ID/invoke/v1/agents \
    -H 'Content-Type: application/json' \
    -H 'anthropic-version: 2026-10-21' \
    -H 'anthropic-beta: managed-agents-2026-04-01' \
    -H "Authorization: Bearer $(gcloud auth application-default print-access-token)" \
    -d '{"model": "claude-opus-5-5", "name": "Harvest Analyst"}'
```

The location segment is `global`, and the path ends in `/invoke/v1/agents`. Her POST must include the `managed-agents-2026-04-01` beta header, as on the other platforms.